Recovering from a failed activation check depends on which cloud hosts your customer-owned bucket (External Storage in the Admin API, under the Enterprise Frontier Safeguards beta). Google Cloud Storage users act on each `message`, leave 10 minutes after any repeated apply, and send the request again, unless told to create new External Storage, in which case that new one gets activated. Amazon S3 users correct every listed problem and repeat the activate call; only `already_registered` is handled differently. Both work from `error.details.failed_checks`, whose S3 objects carry `check`, `role`, and `message`.